A media company owns a newspaper, a podcast studio and an events arm. Its systems administrator, Priya, keeps getting requests like "let editors use this but not the sales staff," and she cannot act on any of them because nobody has agreed how the company is divided up inside Claude Enterprise. The decision she faces is Structure & Identity, the first of five in a Claude Enterprise rollout. It settles two questions: how many organizations the company runs, and which groups live inside them. Structure & Identity comes first because every other control scopes to the groups defined there. Priya, working with Owner-level access, should decide the number of organizations and define the groups, and only afterward move on to Access, Governance, Spend and Visibility.